**Q: My MCP tool computes an answer. What shape do I return so Claude can read it?**

Return an object with a `content` array. In the MCP TypeScript SDK, the handler is the function you pass as the last argument to `server.registerTool`. It runs when Claude calls the tool, and whatever you put in `content` is the tool result Claude reads. The `roll_dice` handler in Claude's MCP server quickstart, written in JavaScript, returns one text block:

```js
async ({ sides, count }) => {
  const rolls = Array.from({ length: count }, () => 1 + Math.floor(Math.random() * sides));
  const total = rolls.reduce((a, b) => a + b, 0);
  return { content: [{ type: 'text', text: `Rolled ${count}d${sides}: [${rolls.join(', ')}] total=${total}` }] };
},
```

The block has `type: 'text'` and a `text` string, which here reports each roll and the total.